"Create implementation materials" is a follow-up prompt in the workflow improvement planner, a Claude Academy use case for Claude.ai. It applies after the workflow improvement has been defined. The user asks Claude for the specific materials needed to put it in place: example prompts to use, any template files, the specific MCP connections to set up (links that give Claude direct access to the organization's tools), and a step-by-step guide to follow.